**Reading the claude.ai entries in Claude Code's `/mcp` panel**

The `/mcp` command lists the MCP (Model Context Protocol) servers available to a Claude Code session, including connectors, which are servers added in claude.ai. Four labels and rows in the panel are specific to connectors.

| What the panel shows | What it means | What to do |
| :- | :- | :- |
| `managed` | Your organization manages the connector's authentication in claude.ai. The `/plugin` manager shows the same mark. | Nothing. Claude Code connects and applies your organization's tool controls exactly as it otherwise would. |
| `Show unused connectors` | Connectors you have never signed in to are collapsed behind this row, at the end of the claude.ai section. | Select the row to expand them. |
| A connector listed as hidden | A server you added in Claude Code points at the same URL and takes precedence. | Keep your server, or follow the removal instructions in `/mcp` to use the connector. |
| `session token rejected` | claude.ai refused the token from your Claude Code login. | Run `/login`, then reconnect the connector from `/mcp`. |

The collapsed row exists so that a list provisioned by an organization doesn't fill the panel. It never absorbs a connector you signed in to earlier, which stays in view even while it needs re-authentication.

The rejected-token state can also appear in a connector's detail view as `claude.ai rejected the session token`. Authorizing the connector a second time won't clear it, since the connector's own authorization in claude.ai was not the thing refused.